Consider a Java deployment where the base URL comes from `ANTHROPIC_BASE_URL` while the Claude API key is supplied by application code. The Anthropic Java SDK handles this with one builder chain that first loads system properties or environment variables and then sets the key explicitly. The loading step is the builder's `.fromEnv()` method, placed ahead of `.apiKey(...)`.

```java
import com.anthropic.client.AnthropicClient;
import com.anthropic.client.okhttp.AnthropicOkHttpClient;

AnthropicClient client = AnthropicOkHttpClient.builder()
    // Configures using system properties or environment variables
    .fromEnv()
    .apiKey("my-anthropic-api-key")
    .build();
```